Converting an ordinary Claude call into a batched one in Go starts with changing a type name. The messages can stay as `[]anthropic.MessageParam`, built with `anthropic.NewUserMessage` and `anthropic.NewTextBlock`, but the struct around them can't remain an `anthropic.MessageNewParams`. The two structs share most fields, not necessarily all, so check each one. For the Message Batches API, the Anthropic Go SDK expects `anthropic.MessageBatchNewParamsRequestParams`.

```go
msgs := []anthropic.MessageParam{
    anthropic.NewUserMessage(anthropic.NewTextBlock("Summarize climate change impacts")),
}
p := anthropic.MessageBatchNewParamsRequestParams{
    Model:     "claude-opus-5-6",
    MaxTokens: 16000,
    Messages:  msgs,
}
```